**The Marketing plugin for Claude**

The Marketing plugin gives Claude skills to draft content, plan campaigns, hold brand voice and report on performance. Two of its skills are `/competitive-brief` and `/campaign-plan`. The `/competitive-brief` skill reads a competitor's public materials against your positioning and writes the comparison brief, which makes it a starting point for a competitive comparison in Claude Cowork. The `/campaign-plan` skill drafts the campaign brief from a goal. Where an admin manages plugins, the plugin may not be available to you yet.